**Code in Claude Desktop (Claude for Government setting)**

**Code in Claude Desktop** lets Claude for Government members use Claude Code inside Claude Desktop to write and run code. It is listed under **Product availability** on the **Config** page of the admin portal, applies to Claude Desktop, and is on by default. Without Code, members cannot continue their existing Code sessions.